The hover options on a chart that Claude creates in a Claude.ai chat appear when the user moves the pointer over the chart. They include copying the chart as an image and saving it as an Artifact. Saving as an Artifact suits a chart that the user wants to revisit, such as a plot of grant options that will be consulted again later in the season.